The `/pre-meeting` skill, part of Anthropic's Claude for Financial Advisors plugin, forbids saving a portfolio to the analytics platform when it is built on positions the advisor didn't supply. The skill calls this "No stand-in holdings." The rule extends to proxies: if a position won't resolve, a substitute for it is never Claude's own pick, and being asked to choose one does not count as the advisor naming it.